**Q: As far as I know, hooks in our organization's plugins only fire in Cowork, and Claude Desktop always opens on Cowork. Is that still right for third-party deployments?**

Neither has held since Claude Desktop v1.52386.0 (2026-09-10), which changed both behaviors for third-party (3P) deployments. Hooks from organization plugins began running in Chat too, as they do in Cowork, so a hook shipped in one of your plugins is no longer limited to Cowork. App launch changed as well: the app opens the home composer on whichever mode was used last, Chat or Cowork, instead of always opening Cowork first. Someone who last worked in Chat lands in Chat mode at the next launch.